**Why a failed response calls for a fresh thread**

A response that missed its schema should stay out of the conversation history, yet one Claude API feature can hold on to it. The fix is to begin another thread, using a new create request, that doesn't include it. With the same feature, a stream ends in an `error` event once part of a strict tool call has gone out. This is how message threads behave at `schema_enforcement_failed`, a stop reason on models later than Claude 5.5.